C, C++, C#, Java and PHP are languages that teams don't always associate with AI coding tools, yet Anthropic claimed in May 2026 that Claude Code performs better on them than most teams expect, especially with the model releases that were recent then. Codebases in these languages fall under a broad category that also includes million-line monorepos, legacy systems built up over decades, dozens of microservices across separate repositories, and combinations of them. Anthropic's article on Claude Code best practices, dated May 14, 2026, calls all of these a "large codebase."